**How do I take a service account out of one of my workspaces through the Claude API?**

Call the Delete Service Account Workspace Member endpoint. It is an HTTP `DELETE` whose path names both the workspace and the service account:

```
DELETE /v1/organizations/workspaces/{workspace_id}/service_accounts/{service_account_id}
```

The request removes that service account's membership in that workspace. You authenticate with an OAuth access token that has the `org:admin` scope, since Admin API keys are not accepted here. Two exceptions are worth knowing before you script it. An archived workspace returns 400. The default workspace behaves differently: deleting the implicit membership there returns 200 but changes nothing, and deleting an explicit row reverts the service account to the implicit `workspace_user` membership.